**Which field types an MCP form can contain**

An event planner's in-house developer is sketching a catering questionnaire: a company name, a head count, a yes-or-no on dessert, a list of guest records, and a pick-several list of cuisines. He wants to know which of these his server can ask for in one form.

In the Model Context Protocol (MCP), specification 2026-07-28, a server requests a form with a form-mode `elicitation/create` request, and each property in its `requestedSchema` is a `PrimitiveSchemaDefinition`. That type is one of four things: `StringSchema`, `NumberSchema`, `BooleanSchema` or `EnumSchema`. The company name is a string, the head count a number and the dessert question a boolean. The cuisines also fit, because multi-select enums are the only arrays allowed. The list of guest records does not fit: nested objects aren't permitted, and it isn't a multi-select enum.